Which client you send a Claude request from matters once your app mixes two kinds of calls. Requests that set `fallbacks` belong on a client built without middleware. Sending one through a client configured like the Python example below raises an error:

```python
from anthropic import Anthropic, BetaRefusalFallbackMiddleware

client = Anthropic(
    middleware=[
        BetaRefusalFallbackMiddleware([{"model": "claude-opus-4-8"}]),
    ],
)
```

The conflict comes from client-side fallback, the beta Messages API middleware shown here, which retries refusals from inside the SDK and covers every request that the client sends.